# Design note: which model family travels across platforms under EFS

**Context.** Our product serves Claude to customers, and we plan to offer them Enterprise Frontier Safeguards (EFS). EFS gives eligible customers supported models while we or they hold the bucket containing their safety data. We want to know how portable each model choice is if we run on more than one platform.

**Constraint on maturity.** EFS for customer traffic is Beta on the Messages API everywhere it is listed: the Claude API, Claude Platform on AWS, Amazon Bedrock (bedrock-runtime), and both the Anthropic managed and Google managed forms of Claude Models on Google Cloud. No platform choice gets us out of beta.

**Most portable option.** Claude Fable 5.2, Claude Fable 5.1 and Claude Fable 5 are supported on the Claude API and on Claude Models on Google Cloud (Anthropic managed). They are also the only models that the Google managed variant supports, and the only ones on Amazon Bedrock (bedrock-runtime). Claude Platform on AWS lists "All models".

**Less portable options.** Opus and Sonnet are named individually only for the Claude API and the Anthropic managed Google Cloud variant:

- Seven Opus models: Claude Opus 4.5, Claude Opus 4.6, Claude Opus 4.7, Claude Opus 4.8, Claude Opus 5, Claude Opus 5.5 and Claude Opus 5.6.
- Four Sonnet models: Claude Sonnet 4.6, Claude Sonnet 5, Claude Sonnet 5.5 and Claude Sonnet 5.6.

**Decision.** Features that must work under EFS on all five platforms use one of the three Fable models. Features that need Opus or Sonnet stay off the Google managed variant and Bedrock.